**Check on the Fetch split button (MCP Inspector)**

**Check** is the second action of the **Fetch** split button in the Server Card import dialog of the MCP Inspector web client (2.21.0 and later); the button's arrow switches between them. It runs the hosting checks, which examine how a Server Card (the JSON description of a remote MCP server) is hosted, and it neither imports nor connects. **Check** accepts a card URL, a catalog URL or a domain. A URL is tested exactly as given, with no attempt at `<url>/server-card`, so enter the card's URL rather than the MCP server's.